# Queuing an MCP draft that has no SEP number

An early Model Context Protocol (MCP) proposal that lives in a working group or extension repository, lacks a SEP number and has not been approved by its sponsoring group can still appear in the SEP review queue. Its location is unrestricted, whereas formal review requires a link to a pull request in the specification repository. The kind of entry that allows this is a pre-review entry, which asks for early feedback rather than approval.